A policy clause like "no one who looks under 25" calls for judgment, and some other clauses offer no way of being checked. Anthropic's cookbook "Content policy enforcement with Claude" accounts for both kinds when Claude converts a policy into rules. The first kind is turned into a field whose answer is supplied when a submission is read at extraction time, known as a judged field. The second kind does not silently disappear: the cookbook's compiler lists it as uncompilable.